**Q: I run my own MCP client because I want MCP prompts and resources, not only tools. Translating MCP objects into Claude API shapes is tedious. Any shortcut?**

Client-side MCP helpers do that translation. They are SDK helpers on Claude Platform that convert between MCP types and Claude API types, and they are intended for developers in your position, who run their own MCP client. Typical reasons to do so are local servers, MCP prompts and MCP resources.

They differ from the MCP connector, which connects Claude to remote MCP servers so it can call their tools without any MCP client on your side. With the helpers, the client remains yours and the SDK handles the type conversion.